**My script runs `base64` on each PDF and splices the result into `ant messages create`. It feels clumsy. Better option?**

Remove that step and point the `data` field at the file with a quoted `@` path. The `ant` CLI detects the file type and base64-encodes binary files automatically before calling the Messages API:

```bash
ant messages create \
  --model claude-opus-5-6 \
  --max-tokens 1024 \
  --message '{role: user, content: [
    {type: document, source: {type: base64, media_type: application/pdf, data: "@./scan.pdf"}},
    {type: text, text: "Extract the text from this scanned document."}
  ]}'
```

When you want to choose the encoding yourself, two prefixes override detection: `@file://` forces plain text, and `@data://` forces base64.